A no-gap change on Docker Compose moves a Claude Enterprise MCP tunnel's single host to a second Compose project in five steps:

1. Edit the files in `config/`, unless that is already done.
2. Start the new `mcp-proxy`.
3. Start the new `tunnel-client`.
4. Test the new project with tool calls from Claude.
5. Stop the first project.

Run all five in one shell, in the install's deployment directory. When the change involves new images, begin with the "Upgrade to a new release" procedure, which sets the images before these steps start.